**Design note: a token dashboard built on Office agents traces**

*Scope.* The dashboard reads from a custom OpenTelemetry collector, which Office agents support for Claude Enterprise organizations and for Amazon Bedrock, Google Vertex AI and gateway deployments.

*Data path.* A custom collector receives traces but no metrics. The design relies on the fact that each internal product counter also writes an identically named span event onto the currently active span, so counter signals can be derived from trace data.

*Usage panel.* Every `agent.stream` span (one API call to Claude) carries `office_agent.token.usage` events, one for each token type whose count isn't zero. The panel sums `token_usage.token_count` by `token_usage.model` and by `token_usage.type`, which is `input`, `output`, `cacheRead` or `cacheCreation`. The event has the same shape as the `*.token.usage` counter of other Anthropic products, so one collector can total token cost across products by grouping on `service.name`. For Office agents that value is `office-agent`.

*Compaction panel.* Compaction is the automatic summarization of a conversation when its context approaches the window limit, and each occurrence yields one `agent.compaction` span of kind CLIENT. The panel plots `compaction.pre_tokens`, `compaction.post_tokens` and their delta, `compaction.tokens_saved`, and splits on the boolean `compaction.success`. It doesn't split on `compaction.trigger`, which is currently always `reactive`.

*Filters.* Compaction spans can be queried without the root span, because they repeat `agent.surface`, `agent.vendor`, `session.id`, `office.platform`, `office.version`, `user.email` and `user.bucket`. The two user attributes exist only under Claude account sign-in, so per-user filters are omitted for direct-provider deployments.